A biology graduate student pays for a Max subscription and uses Claude Code to clean up her analysis scripts. One evening she runs `/usage`, sees a dollar amount beside `Estimated cost`, and worries that it is an invoice.

It is not her bill. The Session block in Claude Code's `/usage` shows API token usage and is intended for API users. On the Pro, Max and Ultra plans, the `Estimated cost` figure does not state what the subscriber is billed.

The parts meant for her are on the same `/usage` screen: subscribers see plan usage bars, activity stats and a usage breakdown there. If she uses usage credits and wants to know how they are billed, the Claude Help Center article "Manage usage credits for paid Claude plans" explains it.